**Q: I maintain an open-source project, and Claude Code's `/ship` refuses to commit my changes there. Is something misconfigured on my end?**

If the message reads `For a public repository /ship doesn't commit anything for you` or `from this window /ship doesn't push to a public one`, the cause is that the repository is public. `/ship` looks at the repository before it commits, and for a public one it leaves that step to you. Commit your work yourself, on a branch other than the default branch. If you're using Claude Code in VS Code or the Desktop app, switch to a terminal session as well. Then run `/ship` again with the same arguments you gave it before.